**Q: Desktop Steward plugin: it's only a folder organizer, correct?**

No, it covers more than folders. Tidying and finding files is one of the jobs its Claude marketplace listing names, but the listing also says the plugin lets Claude fill in and sign PDFs, read bank statements and bills, find deadlines, and check messages for scams. Most of those jobs are closer to paperwork than to file sorting. Claude carries them out through the Desktop Steward app on your computer, which the listing describes as free.